**Q: I heard Anthropic still thinks AI ends up helping defenders over time. True?**

True, as of December 18, 2026. In the article "Seven security projects for defenders to start now," written by Cybersecurity Lead Michael Moore, Anthropic said it remained optimistic that AI will favor defense in the long run. It also named two conditions on how much agents can help: the data they can reach, and how safely an organization can ship changes. The seven projects in the article, which run from observability and patching to incident response and post-quantum cryptography, aim to improve both of those.